Accepting or rejecting each edit is left to the user in the redlining experience Anthropic announced on December 16, 2026. To support that review, all the tracked changes, also called redlines, are listed together in a single place where the user can go through them one at a time. This arrangement for reviewing Claude's edits to a counterparty's markup belongs to Claude for Word.